With errors suppressed, a restaurant supply-ordering agent looks healthy, yet its developer has no idea how often it is still losing earlier reasoning. The error rate no longer says anything, because the agent sends `prefix_mismatch_behavior: "drop_block"` to the Claude API.

Under preserved thinking, a replayed `thinking` block fails the prefix check when the conversation before it has changed, and `"drop_block"` removes such blocks while letting the request succeed. The evidence is in the response's `input_transformations` field, which is present only with the `thinking-binding-controls-2026-08-01` beta.

For each session, count the responses whose `input_transformations` has a `prefix_binding_mismatch` entry. A `model_binding_mismatch` entry comes from the separate model check after a model change, not from an edit. The count tracks the damage during the stopgap; the next step is fixing the edit that causes the drops.